A coffee subscription business already has Claude reading its roasting schedule through a deployment that made its own certificates at install time. A second cluster is coming and both should trust one signing authority, so the developer looks for a setting to flip on the live deployment.

The deployment is a tunnel stack for an MCP tunnel in Claude Enterprise, installed with a setup token. A setup token doesn't let several clusters share one certificate authority (CA), so the business must move to its own certificates. On a running install, changing the certificate option takes a second install, which replaces the first.

The developer should schedule a replacement install rather than an edit. Under the new option, the team creates the CA and an Owner or Primary Owner adds it in claude.ai. The new stack needs a connect token, but no setup token.